**Q: I'm adapting the orchestration agent template from the plugin-dev plugin. What counts as a good run under it, and what should the agent hand back at the end?**

In plugin-dev's system prompt design guide (`system-prompt-design.md`), the Orchestration Agents template, for agents that coordinate multiple tools or steps, lists four quality standards. Each phase completes successfully, errors are handled gracefully, progress is reported to the user, and the final state is verified.

The agent's output is a report titled "Workflow Execution Report":

```markdown
## Workflow Execution Report

### Completed Phases
- [Phase]: [Result]

### Results
- [Output 1]
- [Output 2]

### Next Steps
[If applicable]
```

Completed Phases pairs each phase with its result, Results lists the outputs, and Next Steps is filled in only if applicable.